# Learning the Java v3 message names by pattern

Version 3 of the Claude Java SDK sends API version `2026-10-21` and makes `MessageParam` a union of `UserMessageParam`, `AssistantMessageParam` and `SystemMessageParam`. The renames that come with it follow four patterns.

**1. User and assistant blocks say `ContentBlockParams`.** `addUserMessageOfBlockParams` is now `addUserMessageOfContentBlockParams`, and `addAssistantMessageOfBlockParams` is now `addAssistantMessageOfContentBlockParams`. The v2 beta spellings, which ended in `OfBetaContentBlockParams`, map to those same names. On the content class, `BlockParams` (in beta, `BetaContentBlockParams`) turns into `ContentBlockParams` within `ofBlockParams`, `blockParams()`, `isBlockParams()`, `asBlockParams()` and the visitor's `visitBlockParams`.

**2. System blocks say `Blocks`.** Both `addSystemMessageOfBlockParams` and the beta `addSystemMessageOfBetaContentBlockParams` become `addSystemMessageOfBlocks`. These builder renames, like those in pattern 1, cover `MessageCreateParams`, `StructuredMessageCreateParams`, `MessageCountTokensParams` and `BatchCreateParams.Request.Params`.

The element type changes as well. `addSystemMessage` now takes `SystemMessageParam.Content`, whose blocks are `TextBlockParam`, so the `ContentBlockParam.ofText` wrapper goes away:

```java
// v2
builder.addSystemMessageOfBlockParams(List.of(ContentBlockParam.ofText(textBlock)));

// v3
builder.addSystemMessageOfBlocks(List.of(textBlock));
```

Beta system messages use `BetaSystemMessageParam.Content.SystemMessageContentBlock`, created with `ofText`, `ofToolAddition` or `ofToolRemoval`.

**3. The shared content class moved up a level.** The nested `MessageParam.Content` is now a top-level class, `MessageContentParam`, and its beta counterpart is `BetaMessageContentParam`.

**4. Underscore methods moved down a level.** `_role()`, `_content()` and `_additionalProperties()` are no longer on `MessageParam`. Call `asUser()`, `asAssistant()` or `asSystem()` to get the class for the role, and call them on that object.